A platform engineer at a logistics firm has a script that updates where the company's monitoring data gets sent, and it authenticates with the same key the team has used for months. One morning in mid-December she wants to know whether that key is still enough for the job.

It is not. On December 16, 2026, Anthropic's Claude changelog announced that Console API keys can now only view and test telemetry destinations, the places where telemetry data is sent. Adding, changing or deleting a destination no longer works with a Console API key. Her key can still view a destination and test it. For the update itself, she now uses OpenTelemetry settings in the Console, an admin sign-in to the ant CLI, or a service account's `org:admin` token.